`max_uses_exceeded` is the `error_code` returned once a turn has reached the `max_uses` cap on the advisor tool, the beta Claude Messages API feature that lets an executor model consult an advisor model. Every further advisor call in that turn gets an `advisor_tool_result_error` with this code. The executor carries on with the task without more advice.

```json
{
  "type": "advisor_tool_result",
  "tool_use_id": "srvtoolu_abc123",
  "content": {
    "type": "advisor_tool_result_error",
    "error_code": "max_uses_exceeded"
  }
}
```